# Troubleshooting: Claude Desktop programs remain in home directories on an SSH host

**Symptom.** You preinstalled the remote server and Claude Code on a Linux host for Claude Desktop SSH remote sessions, and you turned on the managed key `sshHostProgramsPreinstalled`. SSH users still have program files in `~/.claude/remote/srv/` and `~/.claude/remote/ccd-cli/`.

**Cause.** Until that key is on, Claude Desktop places its own copies of the two programs in those folders of the SSH user's home directory. Turning the key on doesn't clean them up. Claude Desktop leaves the earlier copies alone, and they stay on the host until someone removes them.

**Check before removing anything.** Two things must be true:

* Every device that connects to the host has `sshHostProgramsPreinstalled` on. After the user quits and reopens Claude Desktop and connects to a host, `ssh.log` in the device's logs directory contains `two programs preinstalled on SSH hosts` when the key is on. Look for the line on each device and not only on a pilot device, because Claude Desktop can upload both programs to home directories if it can't read a device's policy.
* No work still runs from the home-directory copies.

If either check fails, wait.

**Fix.** Ask each SSH user to delete the copies in their own `~/.claude/remote/srv/` and `~/.claude/remote/ccd-cli/`.

**Warning.** Don't delete these copies as root. The administrator decides when the two conditions are met and tells the users, and the removal itself belongs to each user.